**Access from Kenya, Cameroon and their regions**

An organization with staff in Kenya, Uganda, Tanzania, Rwanda, Burundi and Djibouti has them all in places where Anthropic's assistant is available. The island countries of Madagascar, Mauritius, Seychelles, Comoros, and São Tomé and Príncipe are covered too, as are Cameroon, Gabon, Chad and Equatorial Guinea. The Congo entry reads Congo (Brazzaville). Each is named in the Claude Help Center article "Where can I access Claude?" as a location with access to Claude.